A marketing agency keeps a separate Claude Console workspace for each of its brands. Its ad-copy generator serves all of them, and the developer has been juggling a lookup table with a different secret for every brand. He would prefer one credential that works in several workspaces.

The **Scope** setting handles this. When creating a Developer API key, the secret that lets code call the Claude API, **Scope** names the workspace the key works in. If the key needs several workspaces, he chooses **Organization**.

That choice adds an obligation to his code: every Claude API request made with the key must name a workspace in the `anthropic-workspace-id` header. His generator therefore still has to know which workspace belongs to the brand it is writing for, and it sets that header on each request instead of switching secrets.